Matching Claude Academy enrollments to people by email address is possible through the Admin API, because members' addresses are part of what the enrollment permission exposes. Anyone handed a key with that permission can read those addresses too. On an Enterprise Admin API key, the permission, or scope, is named `read:academy`, and the primary owner is the role that can select it.